**Q: I've always assumed I can write the first few words of Claude's answer myself and have any model carry on from there. Now I'm getting a 400 error. What's going on?**

The technique is called prefill, and not every model supports it. In the Claude Messages API, prefill means that the final entry in `messages` uses the `assistant` role. The response then continues immediately from that content, which constrains part of the answer:

```json
[
  {"role": "user", "content": "What's the Greek name for Sun? (A) Sol (B) Helios (C) Sun"},
  {"role": "assistant", "content": "The best answer is ("}
]
```

On models that don't support prefill, a `POST /v1/messages` request ending with a partial `assistant` response returns a 400 error. Check whether the model you request supports it.